**Q:** I want to stop Claude Code's sandboxed commands from writing to `.git`. What will break? Also, I work in a linked worktree, so which folder do I block?

**A:** Git commands that write will fail inside the sandbox, and `git commit` is one example. In a linked worktree, the folder to block is the main repository's `.git` folder.

Blocking writes lowers a specific risk in Claude Code's Bash sandboxing. A sandboxed command can write to parts of `.git`, and malicious files planted there may lead git to write files or run programs outside the sandbox the next time you, Claude Code, or CI runs git. The other way to lower that risk is to use auto mode with the regular permissions sandbox mode.